**Where "Ask your admin for a higher limit." comes from**

A Code user in Claude Desktop 19.9903.0 or later may read `Ask your admin for a higher limit.` after a Claude apps gateway stops them at a spend limit with a `429`. That line replaces the gateway's message in Code sessions other than local ones outside WSL. A local Code session outside WSL, from version 4.23118.0, displays what the gateway wrote. In both cases the card is titled **Spend limit reached**.